**Decision guide: environment variable or setting in Claude Code?**

Several Claude Code features can be turned off with either an environment variable or a settings key. The relationship between the two differs by feature.

*Either one will do.* For background agents and agent view (`claude agents`, `--bg`, `/background`, and the on-demand supervisor), `CLAUDE_CODE_DISABLE_AGENT_VIEW=1` and the `disableAgentView` setting are equivalent. The same holds for `CLAUDE_CODE_DISABLE_BUNDLED_SKILLS=1` and `disableBundledSkills`, which remove bundled skills and bundled workflows while leaving skills from installed plugins, `.claude/skills/`, and `.claude/commands/` in place.

*Pick the variable when no settings file may undo the choice.* The Artifact tool publishes session output as a private web page on claude.ai. After you set `CLAUDE_CODE_DISABLE_ARTIFACT` to `1`, no settings file brings the tool back. For a settings-file switch, set `enableArtifact` to `false`. The `disableArtifact` key also turns the tool off but is deprecated.

*Pick the variable to override a setting that turned a feature off.* `CLAUDE_CODE_DISABLE_AUTO_MEMORY` accepts two values. With `1`, Claude neither creates nor loads auto memory files. With `0`, auto memory is forced on even where `autoMemoryEnabled: false` would have disabled it.

*Pick the variable to settle competing renderer choices.* `CLAUDE_CODE_DISABLE_ALTERNATE_SCREEN=1` outranks both `CLAUDE_CODE_NO_FLICKER` and the `tui` setting. It replaces fullscreen rendering with the classic main-screen renderer, so the conversation stays in the terminal's native scrollback, where `Cmd+f` and tmux copy mode behave as usual. `/tui default` makes the same switch. Background sessions opened from agent view are the exception and always render fullscreen.